**Can a single Admin API key cover everything under `/v1/organizations`, federation rules included? I'd like one secret in my script.**

Not for Workload Identity Federation (WIF). The Claude Admin API endpoints for WIF service accounts, federation issuers, and federation rules don't accept Admin API keys, so the `x-api-key` pattern shown for other Admin API calls doesn't carry over. Each WIF request needs the API version header plus an OAuth access token with the `org:admin` scope, which Anthropic grants only to users and service accounts with the admin role. From a terminal, the `ant` CLI obtains one:

```bash
unset ANTHROPIC_API_KEY
ant auth login --profile admin --admin
export ANTHROPIC_AUTH_TOKEN=$(ant auth print-credentials \
  --profile admin --access-token)
```

This sign-in also makes `admin` the active CLI profile for your other shells, so switch back when you finish.